**How do I tell that a privacy-legal triage ran on default settings?**

Look for the `[PROVISIONAL]` tag. When the use-case-triage skill in the privacy-legal plugin (from Anthropic's claude-for-legal repository) runs in provisional mode, meaning on generic defaults instead of your configured profile, it instructs Claude to put that tag on the reviewer note and on every finding block. The output also closes with this note:

> "That was a generic run against default assumptions. Run `/privacy-legal:cold-start-interview` to get output calibrated to YOUR practice — your regulatory footprint, your privacy policy commitments, your risk appetite. 2 minutes."

Running that cold-start interview is how you replace the defaults with your own practice's settings.